**Q: I leave Claude Code running long jobs and would love a hook that reacts only to rate-limit errors, not every failure. Also curious whether interrupts can be filtered.**

Use the `StopFailure` event, whose matcher filters on error type. Setting `"matcher": "rate_limit"` restricts the hook to that error. The error types you can match are `rate_limit`, `authentication_failed`, `oauth_org_not_allowed`, `account_on_hold`, `billing_error`, `invalid_request`, `model_not_found`, `server_error`, `max_output_tokens`, `cloud_credential_error` and `unknown`. A pipe combines several, as in `"rate_limit|server_error"`.

Interrupts can be filtered too. The `Interrupt` event matches on the interrupt source, which is `user`, `session` or `system`. In both cases the matcher is optional, and a Claude Code hook without one runs each time its event occurs.